Less rework is the benefit that GitLab's Claude Marketplace listing claims when agents act on real lifecycle context instead of guesswork. The context comes from a map of four things: the team's code, its work items, its pipelines and its deployments. The listing names GitLab Orbit as the product that does this mapping for agents working in GitLab.